**Claude Tag: "Claude couldn't clone a repository for this session"**

"Claude couldn't clone a repository for this session" is a Claude Tag message in Slack meaning that the clone failed when the session started. A one-off failure is transient, for example a GitHub rate limit: wait a few minutes, then mention `@Claude` in the same thread to retry. If the same repository fails every time, it usually isn't granted for that channel, or the connection it depends on needs to be reconnected. That case goes to the admin who manages the organization's Claude account at claude.ai.